**Q: A colleague told me page one of a strip profile should show the financials as a table and a chart side by side. Does the fsi-strip-profile checklist ask for that?**

It asks for the opposite: financials go in a table or a chart, not both. The quality checklist in the fsi-strip-profile skill, from the investment-banking plugin of Anthropic's anthropics/financial-services repository, lists four items for the first page. There must be a title section giving the company name, ticker and industry. Exactly 4 equal quadrants must sit below that title. The text must be all bullets with no paragraphs, and each bullet is limited to 1 line. The fourth item is the table-or-chart rule for financials.